The Basic Docs plugin for Claude handles a government form in four steps, according to its Claude marketplace listing. Claude finds the form, explains each box in the agency's own words, fills it with what the person says, and then gives a link where the person can check, sign and download the PDF. The listing attaches two limits in one sentence: "Not legal advice, and it hands nothing in."